`diagnostics` left both the `delegate` list and the router's prompt in a single change during the as-tool example run of anthropics/single-agent-loop-kit. As a result, the old route was already out of the router's sight when v1, the variant calling `diagnostics` as a tool, was scored. The dispatch code is still on the branch and would run `diagnostics` if asked, so the list the router is shown is the only thing keeping the old route closed. The person chose to leave the branch exactly as it was scored.